Refreshing the access token and adding scopes solve different Zoom REST API authorization errors. A refresh is the fix for a 401 Unauthorized response, where the thing to check is whether the token has expired. Adding the required scopes in the app config is the fix for a 403 Forbidden response, where the scopes are what to examine. The partner-built Zoom plugin in anthropics/knowledge-work-plugins gives both pairings in its common-fixes table.